`~~chat` is the placeholder for the Chat connector category in the Engineering plugin of the anthropics/knowledge-work-plugins repository. Plugin files use it to mean whatever chat tool the user has connected. The MCP server that the plugin includes for this category is Slack. Microsoft Teams appears in the plugin's CONNECTORS.md as the other option, meaning it is named as an alternative but is not among the included servers.